**`Proxy-Authorization` with the self-hosted Agent Proxy**

`Proxy-Authorization` is the header in which a Claude Code session gives the self-hosted Agent Proxy the credential that Anthropic issued to the session. The proxy removes the header and passes the credential to Anthropic in a separate field of each check, the request description sent before forwarding. If the credential works only through the proxy, that field instead holds the Anthropic token the proxy keeps for it, a token the Anthropic API accepts directly.